# Questions and answers: can a host tighten or loosen Claude Code policy?

These answers apply to machines whose managed settings include `parentSettingsBehavior: "merge"`, where an application that starts Claude Code can pass it parent settings.

**Can a host loosen policy?**
In some ways, yes. Claude Code checks parent settings against an allowlist of restrictive keys, yet a few permitted keys grant access. Until the administrator sets the `allowManaged*Only` locks, the host's permission allow rules and sandbox allowlists apply.

**Can a host's allow rule override an administrator's deny or ask rule?**
No. Deny and ask rules are evaluated first, so they remain in force whether or not the locks are set.

**Can a host restrict an environment variable through `sandbox.credentials`?**
Only with `deny`. A parent's `envVars` entry with `mode: mask` is not forwarded. Parent `deny` entries are forwarded, trimmed to the mode plus the `path` or `name`.

**What happens if a host defines a `sigv4` block in `sandbox.credentials`?**
Claude Code keeps nothing from it except `deny` values. The mere presence of the block sets `streaming`, `presigned`, and `sigv4a`, all three request forms, to `deny`, even if the host meant to address just one of them.

**Can a host block additional plugin marketplaces?**
Yes, on Claude Code v2.1.282 or later. A parent's `blockedMarketplaces` gets through the filter even when all five locks are on, and its entries are added to whatever blocklist a managed source defines. It is let through because a blocklist can only add restrictions.